**A `managed-settings.json` that uses `prependPlugins`**

This Claude Code `managed-settings.json` combines three keys. `extraKnownMarketplaces` registers the `acme-tools` marketplace from a local directory, `enabledPlugins` turns on its `acme-guard` plugin, and `prependPlugins` runs that plugin's mods before the mods users install. The `sec-default@builtin` entry keeps the built-in guard.

```json
{
  "extraKnownMarketplaces": {
    "acme-tools": {
      "source": { "source": "directory", "path": "/opt/acme/claude-plugins" }
    }
  },
  "enabledPlugins": { "acme-guard@acme-tools": true },
  "prependPlugins": ["acme-guard@acme-tools", "sec-default@builtin"]
}
```